**`--data-retention mode=aws_review` on an EFS project**

`--data-retention mode=aws_review` is the retention option that a platform passes to the AWS CLI when creating the Amazon Bedrock project for an Enterprise Frontier Safeguards (EFS) end customer. The project serves that one customer alone. The response includes the project's ID and ARN, and the platform keeps both. Neither a project nor a user profile may ever be reused for a different end customer.

```bash
aws bedrock create-project \
  --name example-co \
  --data-retention mode=aws_review \
  --region us-east-1
```